What should be reported when every check on a test suite passes? The honest answer to its owner is that the suite looks fine, with no invented concerns added to make the review appear thorough. This holds for any eval used to decide which Claude model, prompt or configuration performs better. An eval health audit that ends with zero findings is a valid result.